The owner of a garden supply shop knows one month last year was slow and wants a promotion to fix it, but she does not want any email reaching customers before she approves it.

An example on Anthropic's Artifacts page, made with Claude Design, matches her goal. It starts from numbers in Intuit QuickBooks and uses this prompt:

```
Find my weakest revenue month from last year and plan a promo to address it. Draft the strategy, generate the campaign assets in Canva, segment my list in HubSpot, and stage the send. Show me everything before anything goes out.
```

In Anthropic's description, the user gets a promotion plan, branded assets from Canva, and a send staged in HubSpot. The send is staged, and the user decides what goes out and when.